# Exercise: start a Claude sign-in that also returns the user's name

**Task.** Using Python, write a function for Sign in with Claude (beta) that prepares the redirect for one button click. The app needs the user's identity, email address, and name.

**Hints.** No SDK covers `auth.claude.com`, so the flow uses direct HTTP calls, with `httpx` and `authlib` installed. Define the host, the client ID copied from platform.claude.com after registering your OAuth app, and your redirect URI. An app that authenticates with a client assertion also defines a function returning it, which this step doesn't call.

**Solution.**

```python
import secrets
from urllib.parse import urlencode
from authlib.oauth2.rfc7636 import create_s256_code_challenge

AUTH = "https://auth.claude.com"
CLIENT_ID = "clid_01ABcDeFgHiJkLmNoPqRsTuV"
REDIRECT_URI = "https://app.example.com/claude/callback"


def authorization_request() -> dict:
    state = secrets.token_urlsafe(32)
    nonce = secrets.token_urlsafe(32)
    code_verifier = secrets.token_urlsafe(64)
    code_challenge = create_s256_code_challenge(code_verifier)
    query = urlencode({
        "response_type": "code",
        "client_id": CLIENT_ID,
        "redirect_uri": REDIRECT_URI,
        "scope": "openid email profile",
        "state": state,
        "nonce": nonce,
        "code_challenge": code_challenge,
        "code_challenge_method": "S256",
    })
    return {
        "state": state,
        "nonce": nonce,
        "code_verifier": code_verifier,
        "authorize_url": f"{AUTH}/oauth/authorize?{query}",
    }
```

**Grading notes.**

- The scope string earns credit only with `profile`. `openid email` covers identity and email address, and `profile` adds the name.
- The three random values are created inside the function, so each click gets new ones. Module-level values shared across sign-ins lose marks.
- The caller stores the returned values with the user's browser session. Step 2 checks `state` at the callback, Step 3 sends the Proof Key for Code Exchange (PKCE) verifier with the code, and Step 4 checks `nonce` while validating the ID token.